**`omitClaudeMd` in a Claude Agent SDK `AgentDefinition`**

`omitClaudeMd` is an optional boolean. When set, the user, project and local CLAUDE.md files are left out of the agent's initial context. Managed policy files are an exception and still load. The flag is ignored if the agent runs as the main thread agent. It requires TypeScript Agent SDK v0.3.271 or later, and the Python SDK's `AgentDefinition` lacks it.

```typescript
"style-checker": {
  description: "Checks code style.",
  prompt: "You check code against style rules.",
  omitClaudeMd: true
}
```